A developer at a recruiting firm wrote a log line meant to print which Claude model an agent run used. She treated the value as a plain string, and the log now shows a whole JSON structure. She also wants to list the outside tool servers attached to the run.

In the example response of Get Session, the Claude API's beta endpoint for fetching a Managed Agents session, `agent.model` is an object. The model name sits in its `id` field, beside `effort`, `inference_geo` and `speed`. MCP servers appear under `agent.mcp_servers`, each with `name`, `type: "url"` and `url`.

```json
"mcp_servers": [
  {
    "name": "example-mcp",
    "type": "url",
    "url": "https://example-server.modelcontextprotocol.io/sse"
  }
],
"model": {
  "id": "claude-opus-5-5",
  "effort": { "type": "low" },
  "inference_geo": "inference_geo",
  "speed": "standard"
}
```

Her log line should read `agent.model.id`, and `agent.model.effort.type` for the effort value.